The API overview and the Claude Platform release notes are two references that assist a move from a previous Claude version to a newer model, and each answers a different need. Detailed specifications of the Claude API are what the API overview supplies. The release notes, by contrast, record updates to the API. Anthropic lists both as help resources beside the migration guides.